A Zoom Rivet client's options fall into three groups in the rivet-sdk skill of the partner-built Zoom plugin:

```text
Required:        clientId, clientSecret
Often required:  webhooksSecretToken
Conditional:     accountId, installerOptions, receiver, port, tokenStore
```

Only the first two options are required for every client. `webhooksSecretToken` is needed often but not always, and the remaining five are conditional. Configuring these options is the third step of the Rivet lifecycle, following the choice of auth model.